**Admin here. Which settings govern Claude Code channels for our org, and can developers override them?**

There are two, both managed settings, and users cannot override either. Channels are the research preview feature that lets an MCP server push messages into a running Claude Code session.

`channelsEnabled` is the master switch. It has to be `true` for any channel to deliver messages, and turning it off blocks every channel, including ones loaded through the development flag `--dangerously-load-development-channels`.

`allowedChannelPlugins` decides which plugins may register once channels are enabled. Setting it replaces the list Anthropic maintains, and leaving it unconfigured means Anthropic's default list applies. Users still opt in per session with `--channels` after you've configured these.